**A signup flow that creates duplicates**

The onboarding code of a landscaping proposal writer creates a fresh customer record every time someone clicks "Connect". A garden design firm that disconnected over the winter is about to return, and the developer wonders whether the same path will do. The product uses Linked billing in Claude Platform OAuth (beta).

It needs a branch for returning customers. Each customer has a user profile (`uprof_…`) in the developer's organization, and the firm's profile now reads **Unlinked**, meaning its connection has ended. To link the firm again, the app sends it to approve once more with that existing user profile. No unlink step comes first, because there is no active connection to end.

Creating a second profile would split the firm's usage history. The flow should look up the stored profile ID and reuse it.